**claude-opus-5-5, claude-sonnet-5-5 and claude-haiku-5-5 in the Java SDK**

Three model IDs were added to the Anthropic Java SDK in three separate releases:

| Model | SDK version | Date |
|---|---|---|
| `claude-opus-5-5` | 2.65.0 | 2026-09-22 |
| `claude-sonnet-5-5` | 2.66.0 | 2026-09-28 |
| `claude-haiku-5-5` | 2.69.0 | 2026-10-07 |

The release that brought `claude-opus-5-5`, version 2.65.0, also added inline tool definitions and MCP (Model Context Protocol) tool-list pinning (beta).